**The life of a signing secret**

Each organization webhook endpoint (a URL where Anthropic sends events about your organization; beta on the Claude API) has a signing secret that starts with `whsec_`. Your receiver uses it to confirm that an event came from Anthropic.

*Creation.* The secret is created together with the endpoint. In the Python SDK:

```python
import anthropic

client = anthropic.Anthropic()

endpoint = client.beta.organization.webhooks.create(
    url="https://example.com/anthropic-webhooks",
    name="KMS events",
    enabled_events=["external_key.failed", "external_key.recovered"],
)

print(endpoint.id)
```

The response holds the new endpoint's fields and adds `signing_secret`. Store it securely, because get and list responses don't include it.

*Creation without code.* Someone with the `admin` organization role can manage endpoints in the Claude Console instead, for encryption key events and customer-owned storage events. The Organization tab of the Webhooks page (platform.claude.com/settings/webhooks) displays the secret one time, either when the endpoint is created or when its secret is replaced.

*Daily use.* Deliveries follow the Standard Webhooks specification, so verification needs no Anthropic-specific tooling. Any Standard Webhooks library can check a delivery using the secret. The three headers that arrive with every delivery are `webhook-id`, `webhook-timestamp`, and `webhook-signature`. Trust the event only after the signature passes.

*Replacement.* A `POST` to `/v1/organizations/webhooks/{webhook_endpoint_id}/regenerate_signing_secret` issues a new secret and ends the old one at once. The two secrets are never valid side by side. Anthropic signs everything sent afterward with the new value, including retries of events that first went out under the old one, so the receiver needs the new secret right away.